An infrastructure manager wants to move a mid-sized environment to the cloud and wonders why consultancies traditionally spent so long studying it before touching anything.

The delay came from the cloud migration assessment, the work of mapping application and server dependencies. In Anthropic's case study of Caylent, a consultancy that helps customers build and run systems on AWS, this mapping for a mid-sized environment consumed months of analysis before a single server moved. That was the situation before Caylent Accelerate, the company's Claude-based agentic delivery system.

The cost fell on the consultancy as well as the customer. The Caylent team explained: "Human bandwidth set a hard ceiling on how many engagements we could accurately scope." The problem ran parallel to database migration, where thousands of stored procedures needed manual translation. With Claude, Caylent reported compressing pre-sales environment analysis from weeks to hours.